Three weeks before signing off on a deal, Aisha, the in-house lawyer managing closing, learns that a supplier contract needs the supplier's consent. On past deals, late findings like this one were copied into her list by hand, and some were missed.

The closing checklist in Anthropic's Corporate Counsel Plugin (corporate-legal, in the claude-for-legal repository) is built in two stages. It initializes from the purchase agreement, so its starting items come from the deal's own contract. It then updates itself as diligence surfaces consents that are required. The closing-checklist skill, part of the M&A module, ingests from diligence and from schedule builds.

To see what is blocking closing and the critical path, Aisha runs:

```
/corporate-legal:closing-checklist
```

Like every output of the plugin, the checklist is a draft for attorney review, so she still verifies it and decides.